Enterprise Frontier Safeguards (EFS) for customer traffic is in beta and works only on select Claude models. It lets a company that serves Claude offer EFS to its customers, with safety data in a bucket that the company or the customer holds. Model coverage varies by platform. On Amazon Bedrock (`bedrock-runtime`) and Claude Models on Google Cloud (Google managed), the Messages API models are Claude Fable 5.2, Claude Fable 5.1, and Claude Fable 5.